**Capitalization doesn't get a call past an MCP parameter rule**

If Claude sends `Acme-Private-Web` as the `repo` value to an MCP tool, and your Claude Code settings deny values matching `acme-private*`, the call is still matched. Uppercase and lowercase letters count as the same, both in the value and in the name of the parameter, so you need no extra rules for other capitalizations. This is how deny and ask rules for an MCP tool's parameter behave, the rules shaped like `mcp__github__create_pull_request(repo:acme-private*)`, which settings files support on Claude Code v2.1.352 or later.